A 400 error after narrowing Claude Enterprise Analytics API user activity to one project can come from the ID: only classic projects are accepted, and IDs beginning with `chan_` are rejected. With a valid ID, each day's project activity is counted exactly once. On days without a chat message in Chat and Cowork unified, the claude.ai chat experience that includes Cowork's features, it lands in `chat_metrics`. A single such message sends the whole day's project activity to `chat_cowork_unified_metrics.chat`.